Next quarter, a hotel group's engineering team moves its AI workloads to a different cloud provider. One of those workloads has Claude updating room descriptions on booking websites, and the team needs to know whether the capability exists where they are headed.

That workload relies on the browser use tool (`browser_toolset_20260801`), which lets Claude navigate, read, and interact with webpages. Its status is stable on each of these platforms:

- Claude API
- Amazon Bedrock
- Amazon Bedrock (bedrock-runtime)
- Claude Platform on AWS
- Claude Models on Google Cloud (Anthropic managed)
- Claude Models on Google Cloud (Google managed)
- Microsoft Foundry

Whichever of these the team picks, the browser itself stays with the hotel group's application, which runs every call against its own automation. Two caveats apply: the tool isn't currently available in Claude Managed Agents, and the browser toolset class in the Python and TypeScript SDKs is in beta.